If an environment key sits inside a sandbox in self-hosted Claude Managed Agents, agent-run code can use it against the server to read events and post tool results across all sessions of that environment. The caller's role won't prevent this, because a role governs just the requests sent with that caller's token. The defense is one sandbox per session with no environment key inside, the arrangement that the stacks for getting started and for deploying on Kubernetes already follow.